Marcus coordinates hiring for a retail chain. Whenever he prepares a new opening with Claude Cowork, he switches to other work tools, copies out what he needs and pastes it into the chat. He'd like Cowork to reach those systems itself, provided he still decides what it can touch.

Connectors are the feature for this. They let Claude Cowork work directly with a user's systems, and Cowork is more powerful when it can do so. To set them up, Marcus navigates to Customize → Connectors in Cowork. The control he cares about stays with him: the user controls permissions and access. Connecting tools is one of the setup steps for opening a new role in Cowork, alongside choosing a working folder for files such as the role spec template.